**Q: Why would a skill in Anthropic's Small Business plugin ask me when my Shopify money lands, when Shopify is already connected?**

Because the Shopify connector has no payouts. According to the plugin's connector map, the connector's scopes exclude Shopify Payments, so settlement timing is asked of the owner and never inferred. What it does hold is orders, customers, products with images, stock levels and ShopifyQL analytics, and the shop record carries country and currency. One limit on calls also applies: each Shopify inventory read takes a single `productId`, a rule recorded in the plugin's shared `connector-call-shapes.md` file.